Prices, limits, headers, parameters and feature availability on Claude Platform can change, so a remembered value or one written into a guide may be out of date. During latency work on a Claude API application, such details are looked up in live documentation within the same session. If the page just retrieved conflicts with the optimization guide, the retrieved version is followed. The claude-api skill fixes this as a ground rule of its `/claude-api latency-optimize` subcommand.